The unlink endpoint on `api.anthropic.com`, `POST /v1/user_profiles/{id}/unlink`, gives a back end a Claude API route for unlinking a customer from Linked billing (Claude Platform OAuth, beta). It authenticates with an access token of your app's operator service account, where the revocation request to `auth.claude.com` uses the app's client authentication. Calls to it must carry the `user-profiles-search-2026-08-30` beta header; the revocation request takes no beta header.